**Issuer and audience checks on a Claude Tag identity token**

The issuer check and the audience check are two of the five tests a verifier runs on the JWT that Claude Tag presents through Federated agent access. The issuer check passes only when the `iss` claim is exactly `https://identity.anthropic.com/agents`. The audience check passes only when `aud` is the value registered for your gateway, cloud provider or authorization server. Most JWT libraries skip both unless you configure them, so turn them on explicitly.